**Authentication for Get Messages Usage Report on Google Cloud (Anthropic managed)**

Get Messages Usage Report, the legacy endpoint for an organization's Messages API usage, is authenticated with a Google access token when it is called on Google Cloud (Anthropic managed). An Anthropic API key is not what the request sends. The curl headers are:

```bash
-H 'anthropic-version: 2026-10-21' \
-H "Authorization: Bearer $(gcloud auth application-default print-access-token)"
```

The `anthropic-version: 2026-10-21` header is the same one used in a call to `api.anthropic.com`. New integrations should use `GET /v1/organizations/analytics/usage` in the Usage and Cost Analytics API.